An estimator who also handles purchasing for a make-to-order shop wants to know what to pull from her own folders so that setup reflects how the shop prices jobs and runs its floor.

Two groups in the document intake list of the Claude for Manufacturing plugin's `onboarding` skill concern her. Under quoting and commercial, the list asks for a recent quote sent to a customer, the supplier RFQ (request for quotation) package if there is a standard one, standard supplier quality clauses and commercial terms, and a trade study or design memo if the shop has done one.

Under plant setup, it asks for a shift calendar or shift pattern, a part master / routing export, machine classes, setup times or cutting data if the shop keeps them, and an approved supplier list. The part master / routing line is tagged as skipped when NetSuite is connected.